**Cleanup and error checks after downloading Claude's files**

*Reviewing a teammate's loop that fetches files Claude generated. What needs closing, and which errors are worth checking? Go SDK.*

In the Anthropic Go SDK, `client.Files.Download` hands back an `*http.Response`, so two things get closed: the response's `Body` and your output file. Check four errors: from the download, the create, the copy and `out.Close()`.

```go
for _, id := range fileIDs {
    file, err := client.Files.Download(ctx, id, anthropic.FileDownloadParams{})
    if err != nil {
        log.Fatal(err)
    }
    out, err := os.Create(id)
    if err != nil {
        log.Fatal(err)
    }
    if _, err := io.Copy(out, file.Body); err != nil {
        log.Fatal(err)
    }
    file.Body.Close()
    if err := out.Close(); err != nil {
        log.Fatal(err)
    }
}
```

`fileIDs` holds the `FileID` values from the code execution result blocks, and `os.Create(id)` names each saved file after its id.